**AWS's model card for a Claude model shows a prefix that Anthropic's Bedrock model table marks "No". Is one of them broken?**

A mismatch like that is expected. AWS adds inference profile prefixes over a model's life, so Anthropic's table of Claude models for Amazon Bedrock's `bedrock-runtime` endpoint can differ from AWS's Anthropic model cards. A prefix is the part such as `us` or `eu` that precedes the base model ID and sets where AWS routes the request.

The cards, at `https://docs.aws.amazon.com/bedrock/latest/userguide/model-cards-anthropic.html`, list inference profile IDs and the regions where each one works. A card can also show regions where the base model ID works on its own, although in most AWS regions an unprefixed ID fails with an HTTP 400 error.